Mariam had spent three years writing backend services in Kotlin and had recently started working in Claude Code. She wanted language support there for understanding, restructuring and examining her Kotlin code.

Browsing the Claude plugin marketplace, she found an entry for exactly that: Kotlin LSP. The listing describes it as a "Kotlin language server for Claude Code, providing code intelligence, refactoring, and analysis." A language server is a program that supplies language-aware features to a development tool, and this plugin connects one for Kotlin to Claude Code.

Those three areas covered her needs: code intelligence for understanding her code, refactoring for changing its structure, and analysis for examining it. To get started, she installs the command-line tool that the plugin depends on, which needs Java 17+, with `brew install JetBrains/utils/kotlin-lsp`.